**Reading Managed Agents events without opening a stream**

A raw HTTP client of the Claude Managed Agents beta that prefers ordinary requests to a server-sent events stream can poll for a session's events. It sends a GET to the URL that also accepts input by POST, `/v1/sessions/$SESSION_ID/events`, with no `/stream` suffix. Moving on to the following batch of events takes one query parameter, named `page`, as this cURL request shows:

```bash
curl "https://api.anthropic.com/v1/sessions/$SESSION_ID/events?page=page_abc123" \
  -H "Content-Type: application/json" \
  -H "x-api-key: $ANTHROPIC_API_KEY" \
  -H "anthropic-version: 2026-10-21" \
  -H "anthropic-beta: managed-agents-2026-04-01"
```